When a client cancels a request or drops the connection while a response is still in progress, that response is not captured for the turn. Reading the local session later with the Compliance API's Retrieve local session messages endpoint yields an empty `content` array, without even the partial output the client had already received by streaming. The message has provenance type `content_unavailable` and the reason `client_aborted`, a value limited to assistant-role turns.